**`event.type == "message_delta"` as a stream filter (Anthropic Python SDK)**

`event.type == "message_delta"` is the test that picks out the streaming event holding Claude's stop reason. In the Anthropic Python SDK, the stream is opened with `client.messages.stream(...)` in a `with` block and iterated event by event. Once an event passes the test, the code reads `event.delta.stop_reason` and acts on it only after an `if stop_reason:` guard.

```python
client = anthropic.Anthropic()

with client.messages.stream(
    model="claude-opus-5-6",
    max_tokens=1024,
    messages=[{"role": "user", "content": "Hello!"}],
) as stream:
    for event in stream:
        if event.type == "message_delta":
            stop_reason = event.delta.stop_reason
            if stop_reason:
                print(f"Stream ended with: {stop_reason}")
```